**Project's over. How do I drop one channel's custom Claude instructions?**

*Q: We gave Claude special instructions in a launch channel. The launch shipped, and now I'd like that channel to follow only the workspace's usual guidance. How?*

Set the channel's `instructions` to `None` in the Python SDK, which sends `null`. The Claude Tag API is in beta, is limited to Claude Enterprise organizations, and needs an Enterprise Admin API key. Pass the channel's `slch_` ID:

```python
import anthropic

client = anthropic.Anthropic()

channel = client.beta.organization.claude_tag.slack_channels.update(
    "slch_011CZkZmRt4vNq8sHbYw2KdX",
    settings={"instructions": None},
)

print(channel.settings.instructions)
```

The response has no instructions, because it shows only what the channel stores. From then on, only the inherited instructions apply in that Slack channel. Settings that you didn't include in the request keep their values.